# Onboarding Note: House Rules for Language Handling in Our Claude Fitness Coach

Welcome to the team. Our coaching chat calls the Claude API with Claude Opus 5.6 and serves members in several languages. Four rules govern how we prompt it.

**1. The reply language is always written down.** With no instruction, Claude Opus 5.6 infers which language to answer in from the conversation. That is convenient while prototyping, but a production application should state the target language explicitly. We put it in the system prompt, the standing instruction sent alongside the messages. It is the most reliable location because the instruction stays stable on every turn, including long sessions.

**2. The profile setting drives the prompt.** Members choose a language in a dropdown at runtime. Our code inserts that value into the system prompt text, producing a line such as "Always respond in Italian, regardless of the language the user writes in." We never leave Claude to deduce the member's choice from what they typed.

**3. Both directions are named, and fluency is requested.** Automatic detection of the target language works, yet reliability improves when the prompt states the input language and the output language we want. Where replies need to flow more naturally, we ask for "idiomatic speech as if it were a native speaker," which enhances fluency.

**4. Translation is only part of the job.** Communicating effectively often takes cultural and regional awareness beyond converting words. When you write a prompt for meal suggestions or motivational messages, consider the region the member lives in as well as the language.

Anthropic's general prompt engineering guidance applies to all of these prompts too, and following it can raise multilingual output quality further.